# Self-test: prompt caching in a long-running Claude API agent

**Problem 1.** A team has a working Claude API integration with no prompt caching and little time to spend. Name two quick ways to turn it on.

*Answer.* Use automatic caching, which positions the cache breakpoints without manual placement. Or run `/claude-api add prompt caching to this integration` in Claude Code, whose Claude API skill adds caching to existing code.

**Problem 2.** Where did that skill put explicit breakpoints in the code behind Anthropic's caching measurements?

*Answer.* On the system block, on the most recent user turn, and on the user turn before it.

**Problem 3.** An agent appends `Status: step 4` to one request and `Status: step 5` to the next. Where does the new line go, and what happens to the old one?

*Answer.* The new line goes at the end of the newest user turn, past the last breakpoint. The earlier turn is sent exactly as before, with `Status: step 4` still in place.

**Problem 4.** On an earlier Claude model that doesn't run the prefix check (a check that can return a 400 error for edits to the system prompt or `tools`), Anthropic's long issue-triage sessions switched from low to default effort and added one tool. Rank these timings by cost: mid-session, the request that triggered compaction, the request after it.

*Answer.* Mid-session was the most expensive at $0.95 USD per session. The triggering request followed at $0.92 USD, since compaction had not yet shortened what it carried and the full conversation was written to the cache again. The first request after compaction was cheapest at $0.75 USD. Accuracy stayed within run-to-run noise. On a model that runs the prefix check, the tool is added in a message instead, a feature in beta.